The backend of a travel-planning chat app keeps a running transcript of its exchange with Claude. Its developer wrote a Go function that copies each reply piece by piece into the format used for outgoing requests, and he calls it only after his flight lookup has finished.

The Anthropic Go SDK replaces that function with one method, and the order should change too. A response from `client.Messages.New` is a `Message`, while the history holds `MessageParam` values. `resp.ToParam()` converts the first into the second in a single call. In a manual tool loop, where the app runs Claude's tool calls itself, the assistant response joins the history before any tool call is processed:

```go
messages = append(messages, resp.ToParam())

// ...process tool calls and collect toolResults...

messages = append(messages, anthropic.NewUserMessage(toolResults...))
```

The transcript then shows the assistant turn that requested the flight lookup, followed by the user message that carries its result.